Sorted by cloud platform, the older Claude models line up unevenly. Claude Models on Google Cloud (Google managed) still carries Claude Opus 4.1, Claude Opus 4 and Claude Sonnet 4. Bedrock still carries Claude Opus 4.1, and Amazon Bedrock (`bedrock-runtime`) is the one exception listed for Claude Sonnet 4.5. Apart from those exceptions, all four are retired, a status that Anthropic defines as possibly still available on other cloud platforms.